With empty parentheses, `new Client()` creates an Anthropic PHP SDK client that resolves its credentials from the environment. No API key appears in the code.

```php
use Anthropic\Client;

$client = new Client();
```

This is the default construction and the preferred one for local development, including work with Claude Managed Agents. Credentials can come from `ANTHROPIC_API_KEY`, `ANTHROPIC_AUTH_TOKEN` or an `ant auth login` profile.